**Support thread: "Would the `developer` role let me see more files?"**

*Context: a self-hosted Claude Managed Agents server with the Files API (in preview) turned on.*

**Priya:** I have the `user` role. A teammate uploaded a spreadsheet export and I can't get to it. This is the Python SDK call I use to look at a session's files:

```python
client = Anthropic()
session_id = os.environ["SESSION_ID"]
betas = ["managed-agents-2026-04-01", "self-hosted-files-2026-12-09"]

for file in client.beta.files.list(scope_id=session_id, betas=betas):
    print(file.id, file.filename)
```

Can you make me a `developer`?

**Operator:** That change wouldn't help. File access does depend on your role, but `developer` and `user` get the same reach. Either role covers two groups of files: the ones you uploaded yourself, and the ones that belong to sessions you can read. Your teammate's upload is outside both groups unless it is a file of a session that you can read.

**Priya:** Our nightly job sees that file, though.

**Operator:** The job authenticates with the server API key. That key reaches every file, and so do administrators. What the job can see says nothing about what your role can see.

**Priya:** My previous team ran its own authorization service in front of decisions like this. Does that matter?

**Operator:** It does on a deployment that uses one. An operator's own authorization service needs rules for the `file:` actions. Two examples are `file:get` and `file:attach`, and the rules have to cover the `file:` actions as a group, not only that pair.

**Priya:** If I do get access, can I download the export?

**Operator:** No. Clients can list uploads, read their metadata and delete them, but they can't download an upload.